# How to prepare a Python environment for the Claude Cookbook contextual retrieval guide

The Claude Cookbook guide "Enhancing RAG with contextual retrieval" (September 13, 2024) builds a Retrieval Augmented Generation (RAG) system in Python, so that Claude can answer from a document corpus. It proceeds in four stages: a basic pipeline that sets a performance baseline, Contextual Embeddings (context added to each chunk before embedding), Contextual BM25 hybrid search, and reranking.

**1. Check the machine.** You need Python 3.8+, 4GB+ of available RAM and about 5-10 GB of disk space for vector databases. Docker is optional and is used for BM25 search.

**2. Plan time and money.** Expect 30-45 minutes of work and about $5-10 in API costs for a run through the full dataset.

**3. Install the libraries.**

```
%pip install --upgrade anthropic voyageai cohere elasticsearch pandas numpy
```

Here `anthropic` interacts with Claude, `voyageai` generates embeddings, `cohere` does the reranking, and `elasticsearch` provides BM25 search.

**4. Set three environment variables:** `VOYAGE_API_KEY`, `ANTHROPIC_API_KEY` and `COHERE_API_KEY`.

**5. Name the model and create the client.**

```python
import os
import anthropic

MODEL_NAME = "claude-haiku-4-5"

client = anthropic.Anthropic(
    # This is the default and can be omitted
    api_key=os.getenv("ANTHROPIC_API_KEY"),
)
```

This client from the Anthropic Python SDK generates the contextual descriptions for the chunks. Defining `MODEL_NAME` at the top makes the model easy to change when new models are released.